**Design note: three switches and their defaults in a Claude project**

Projects are in public beta on Pro, Max, Ultra, Team, and Enterprise plans. In a project, Claude coordinates related work from one conversation and gives each task its own thread. The General section of **Project settings** contains three switches that govern what happens without your direct involvement.

**Continue threads automatically when usage limits reset** starts on. When a thread or the project conversation stops because it hit a usage limit, this switch decides whether it resumes by itself once the limit resets.

**Let this project and other projects message each other** also starts on. It determines whether this project can send messages to your other projects and receive messages from them.

**Let Claude access this project from elsewhere** starts off, unless you allowed access in Claude Duet. It determines whether Claude, while working in your other projects, can read this project and manage its threads.

The two cross-project switches cover different abilities. With both at their usual defaults, a backend project and a mobile project can exchange messages, yet Claude in the mobile project can't read the backend project or manage its threads. To permit that, turn on the access switch in the backend project, because the setting belongs to the project being read.

All three switches are changed at claude.ai/code or in the desktop app, never through `settings.json`. Click the gear in the project header, or choose **Settings** from the project's sidebar menu. Flipping a switch saves it. The **Save changes** and **Discard** buttons appear on text fields, such as the goal or instructions, while you edit them.